**Q: Where's the list of official XML tags Claude recognizes? I don't want to use the wrong ones in my prompts.**

You don't need to pick from a list, because you can create your own tag names. Choose a custom name that describes what the tag contains. Sales data, for example, can go inside `<sales_records>` tags, which makes it immediately clear to Claude what that block represents. The name does real work: it gives Claude context about the type of data inside. Other descriptive names follow the same idea, such as `<my_code>` for code that needs debugging, `<docs>` for reference documentation, and `<athlete_information>` for details about a person who needs a meal plan.